**Permission and execution: answering tool calls in Claude Managed Agents**

Claude Managed Agents (beta, header `managed-agents-2026-04-01`) reports a tool call that needs your answer as an event: `agent.tool_use`, `agent.mcp_tool_use`, or `agent.custom_tool_use`. The event carries an `evaluated_permission` value, and `ask` means the call needs a confirmation from your client.

That confirmation is a `user.tool_confirmation` event with two fields to fill in. `tool_use_id` holds the ID of the tool call event, and `result` is either `"allow"` or `"deny"`. The SDKs spell the ID field differently: `toolUseId` in Java, `toolUseID` in PHP, and `ToolUseID` in C# and Go, where `result` also becomes `Result`. In Python:

```python
client.beta.sessions.events.send(
    session.id,
    events=[
        {"type": "user.tool_confirmation", "tool_use_id": event.id, "result": "deny"},
    ],
)
```

Custom tools, which run in your own system, use this same event when their permission is `ask`. Allowing one grants permission and nothing more. The client then has a second duty, which is to execute the tool and send back a `user.custom_tool_result`.

Timing is a separate question. When the agent has workflow runs open, or the session has async tools, a call can wait for confirmation while the session's status remains `running`. A client in that situation should answer on the arrival of the tool call event and should not hold out for `session.status_idle`.

A basic stream loop that switches on `evaluated_permission` for `agent.custom_tool_use` events covers only part of the job. Confirmations for built-in and MCP tools go unanswered, and dropped streams and restarts go unhandled. If a call closes while a person is still deciding, for instance after an interrupt or a denial from another client, the loop runs the tool anyway. For production code in Python, TypeScript, or Go, consider the SDK's tool runners, which reconnect on your behalf.